# Questions from a first rollout of project tags through the Admin API

Finance and IT teams often raise the same questions before they let their own systems label claude.ai projects. The labels are project tags: a tag key such as `cost_code` paired with a value such as `CC-4410`, used to group Claude Enterprise usage and cost in reports.

**Is this API generally available?**
No. The Admin API for project tags is a beta, and its beta header is `ce-project-tags-2026-10-09`. It is limited to eligible Claude Enterprise organizations. A Claude Console organization breaks down cost by workspace with the Usage and Cost Analytics API instead.

**Which setting enables it?**
There is none. If your organization is eligible, it has access already. The Claude Help Center article "Track spend by cost code with project tags" tells you whether you qualify.

**Some teams use classic projects and others use the new projects experience. Are both covered?**
Yes. The same endpoints handle classic projects, whose IDs start with `claude_proj_`, and projects in the new projects experience, whose IDs start with `chan_`. Certain projects are exceptions and return a `404` error, such as those protected with trusted devices.

**Do archived projects need special handling?**
They don't. You read and set an archived project's tags exactly as you would for an active one. This Python SDK call is the same in both cases:

```python
import anthropic

client = anthropic.Anthropic()

project_tags = client.beta.organization.apps.projects.tags.update(
    "claude_proj_01KGp4eZNug9ri4kE35RSppq",
    tags={"cost_code": "CC-4410"},
)
```

Two cautions apply. A tag counts in reports only from the time that you set it, so tagging an archived project doesn't classify its earlier usage. An archived tag key or value is also a different matter from an archived project: if you remove a tag whose key or value is archived, you can't set that tag again.